**Every capital after the first letter gets an underscore in the tool name, doesn't it?**

*That's how I've always done camel-to-snake.*

Not in the Anthropic Java SDK. When it derives a Claude tool name from a class passed to the beta `addTool()` method, it adds an underscore before an uppercase letter in just two situations:

- The letter follows a lowercase letter. The `J` in `ParseJSON` qualifies, while `S`, `O` and `N` don't, giving `parse_json`.
- The letter comes after an uppercase letter and before a lowercase letter. The `P` in `MyJSONParser` qualifies, giving `my_json_parser`.

All remaining cases get no underscore. That includes an uppercase letter after a digit, which is why `S3Upload` becomes `s3upload`. Whatever the position, each letter is made lowercase.